# Sample reply: a customer asks whether EFS reaches their own users

*A platform that serves Claude through Claude Platform might send this to an eligible customer that uses Claude in-house and also builds it into a product.*

Hello Priya,

You asked whether Enterprise Frontier Safeguards (EFS) can cover both your staff's use of Claude and your product's users. Our onboarding steps can give EFS only to your internal use. For your own customers, we have to raise the question with our Anthropic account team, and we can do that for you.

To proceed with internal use, we need you to tell us which of your requests are internal. We'll then keep two user profiles for you, which are the records whose IDs identify a customer's requests, and we'll note which one serves which purpose.

The first profile is set up during onboarding for internal use and nothing else. Its requests go through a workspace with EFS on.

The second profile carries the requests from your customers. We treat all of them together as a single customer without EFS, so you don't need to list them one by one for this purpose. Like any customer who isn't eligible, or who gets neither EFS nor zero data retention from us, this group has a profile that we don't mark as eligible. Its requests include the profile's ID and run through our workspace without EFS.

We can't send your product traffic through the EFS workspace for convenience. EFS applies to every request there, and our bucket holds that workspace's safety data.

Please send a description of your internal requests when you're ready.

Regards,
Tomas